Claude Managed Agents, a beta feature, uses the term environment for the sandbox configuration in which an agent runs. An environment is created a single time and has an ID, and every session you start afterward names that ID. Any number of sessions may point at the same environment. Sharing covers the configuration only: each session receives a sandbox of its own, which is a fresh Linux container isolated from the sandboxes of other sessions.